The `aws_region` client option gives a Claude Platform on AWS SDK client its AWS region at creation, as an alternative to setting the `AWS_REGION` environment variable. TypeScript and PHP name it `awsRegion`, and Go names it `AWSRegion`. Java and Rust both use `.region()`, while C# uses `AwsClientOptions.AwsRegion`. In Python it looks like this:

```python
from anthropic import AnthropicAWS

client = AnthropicAWS(aws_region="us-west-2")
```